**Briefing: Zocks Advisor Intelligence for an advisory team**

**What it is.** The Claude marketplace lists Zocks Advisor Intelligence as a plugin of seven skills for financial advisors. According to the listing, the skills are built exclusively on Zocks' structured meeting intelligence.

**The prerequisite.** The listing states the condition directly: "Every skill requires the Zocks MCP connection and refuses to run without it — no transcript uploads or other connectors can substitute." MCP stands for Model Context Protocol. An advisor who has only a meeting transcript to upload, or only some other connector, cannot run any of the seven skills.

**What is included.**

- client-attrition-risk: attrition-risk ranking
- client-behavioral-profile: behavioral profiles and relationship temperature
- client-journey: client journey dossiers
- held-away-radar: a pipeline of held-away assets, meaning assets kept outside the advisor's management
- household-review-pack: annual review packs
- next-best-action: next-best-action analysis
- tax-opportunity-scan: a two-horizon tax opportunity scan

**A closer look at household-review-pack.** This skill supports periodic client reviews. It prepares a household review on either an annual or a semi-annual basis, and its material comes from the last 12 to 24 months. The review compares the household's earlier goals with its current ones and describes what changed in both its finances and its life. It also covers the decisions that were taken and the commitments that were made. The plugin-wide condition applies here too, so household-review-pack will not prepare a review from uploaded transcripts when the Zocks MCP connection is absent.